A chief financial officer asks the legal team to estimate what an FTC dispute might cost, and in particular by what route the agency could seek money from the company.

The legal team's reference is the currency watch in Anthropic's claude-for-legal product-legal plugin, last verified 2026-05-10. According to that file, AMG Capital (2021) established that §13(b) does not authorize monetary relief. To obtain money, the FTC must use §19 or administrative process instead. The file says this changes the settlement calculus. For the CFO's estimate, the team does not assume monetary relief under §13(b) and looks instead at the §19 and administrative routes when weighing what a settlement would involve.